**Who has to approve a change in the MCP Registry Working Group?**

*If I get the MCP registry group to agree with my spec proposal, is it done? Or does someone else sign off?*

That depends on the kind of decision. In the Model Context Protocol (MCP) Registry Working Group (WG), the authority levels are:

| Decision | Authority |
| - | - |
| Technical design within scope | WG consensus |
| Additive spec change | WG consensus, then Core Maintainer approval |
| Breaking or fundamental spec change | WG consensus, then Core Maintainer approval plus wider review |
| Scope expansion | Core Maintainer approval required |

For a spec change, agreement inside the group is only the first step, even when the change is purely additive. Consensus alone settles technical design that stays within the group's scope.